`/anthropic/v1/messages` is the path at which Claude in Amazon Bedrock, on its `bedrock-mantle` endpoint, accepts Messages API requests. Prompt caching, thinking, citations, and structured outputs all work there, and Resumable Messages is supported as a beta feature. This Ruby SDK call sends a basic message through the endpoint:

```ruby
require "anthropic"

client = Anthropic::BedrockMantleClient.new(aws_region: "us-east-1")

message = client.messages.create(
  model: "anthropic.claude-opus-5-5",
  max_tokens: 1024,
  messages: [{role: "user", content: "Hello, Claude"}]
)
```